A developer supporting a crypto finance team has been chatting with Claude for an hour and decides to report a glitch. She is curious whether only her written report goes out, or some of the chat as well.

Part of the chat goes too, and she gets to see it first. The `tres-request-skill-update` skill in the TRES Finance plugin for Claude Code submits a conversation excerpt alongside the feedback. At the preview stage (Step 4), the skill tells Claude to show her that excerpt in addition to the headline, description and tags. The stated reason is that this gives the user "informed visibility into what leaves their machine."

The excerpt she reviews is the scoped and redacted version, limited to the last 30 exchanges. Claude then asks whether she wants to change anything and submits only on her explicit confirmation.